**`platform_signing_key_deleted`**

`platform_signing_key_deleted` is the Claude Compliance API activity logged when a signing key is permanently deleted. Returned by `GET /v1/compliance/activities`, it describes the deleted key with four string fields. `signing_key_id` is the key's tagged ID, `key_name` is its name, `algorithm` is its algorithm, and `key_backing_type` is its backing type, which is `IN_MEMORY` or `CLOUD_KMS`.